**Q: I'm new to Claude Code plugins. I just installed Atlassian Teamwork Graph CLI. Is it ready to go, or is there another step?**

One step remains. After installing the Atlassian Teamwork Graph CLI plugin, run its setup command:

```
/twg-setup
```

That command connects the plugin and authenticates you with your Atlassian account. Installation comes first and `/twg-setup` second. Once setup is done, the plugin's listing in the Claude marketplace suggests trying natural-language prompts, for example "What are my open Jira issues?" or "Summarize the work I did this week." Those requests draw on the Atlassian account that you authenticated with during `/twg-setup`.